A cheat sheet for a board-game publisher's tooling team has one unclear row: which commands need an extra flag to run as the signed-in developer, and which don't? The team uses the `ant` CLI against a self-hosted Claude Managed Agents server.

The starting point is a terminal where `ANTHROPIC_BASE_URL` holds the URL that the login used:

```bash
export ANTHROPIC_BASE_URL=https://cma.example.com
```

From there the commands fall into two groups. `ant beta:worker` commands reach the server because the variable is set; they ignore `--profile`, so the flag adds nothing. Other `ant` commands take `--profile cma-server` to use the profile that `cma-server-admin login` wrote.

The flag does not replace the export. Without the variable, `ant` can send a request, including any key or secret in it, to `api.anthropic.com` even with the profile passed. Claude Code and `docker compose` stay out of that terminal, since they read the variable too.